A game studio generates the full branching dialogue for each quest with Claude Sonnet 4.6. The biggest scripts run into the 128K-token output limit of the synchronous Messages API, so the team stitches several responses together by hand. Nobody needs these scripts in real time.

The Message Batches API fits better. There, Claude Sonnet 4.6 supports up to 300K output tokens when the request carries this beta header value:

```text
output-300k-2026-03-24
```

The higher ceiling is a beta capability and applies to the Message Batches API; synchronous Messages API calls stay at 128K. If the studio tries other models, the same header raises batch output to 300K tokens on Claude Opus 5.5, Claude Opus 5, Claude Sonnet 5.5, Claude Sonnet 5, Claude Haiku 5.5, Claude Opus 4.8, Claude Opus 4.7 and Claude Opus 4.6.